Claude Tag's Configure page is not available for a Slack group DM, a direct message among several people. Without that page, a group DM can't be given instructions or connections of its own. Forking is also missing: a thread can't be forked from a group DM. Both points are differences between working with Claude in a group DM and working with it in a Slack channel.